**A `seats` condition that reads only `claude/diff`**

In Claude Approvals, a `seats` condition under a rule's `reuse` key decides when people's approvals are kept after a push. When `claude/diff`, the classifier that rates how much the pull request changed, is the only classifier in that condition, it can keep approvals in two harder cases: after GitHub dismisses them at a push, and after a force-push that changes the diff and replaces the approved commit. Rebases, amends, and squashes fall into the second case.

```yaml
# in .claude/approvals.yml, on a rule
    reuse:
      seats: "claude/diff <= same_intent"
```